**What to save after registering a bucket**

A script that sets up customer-owned storage for Enterprise Frontier Safeguards (EFS, beta) should store one value from the registration response, since the steps that follow use it: the `id`, recognizable by its `estrg_` prefix. The rest of the response returns the `display_name` and `provider_config`, gives `created_at` and `updated_at` timestamps, shows `setup_template_version` as `null`, and reports `status` as `{"type": "pending_configuration"}`. The object describing the Amazon S3 bucket is marked `"type": "external_storage"`.